**We run several AI platforms. My understanding is that Zapier keeps its Skills outside Claude Cowork for that same reason. True?**

That matches what Joe Stych, Zapier's Head of Product Marketing, told Anthropic. Zapier uses several AI platforms internally, so it prioritizes interoperability and has organized around Skills and MCP Tools as the core units. Skills, the reusable instructions that capture how a team works, are stored in local files instead of on Cowork specifically. Stych said this allows easy retrieval, modification and headless use across the organization and across platforms. The company also uses Zapier MCP servers, which are client-agnostic and define custom tools it uses often.